**Q: I learned to open the stream first and send the message afterwards in Claude Managed Agents. I did the same with the Python reference custom tool loop and it quit immediately. Why?**

The order is reversed for this loop. Opening the stream before sending the `user.message` is right for the simple streaming loop, the single `client.beta.sessions.events.stream(session.id)` block. The reference custom tool loop, the async one that can reconnect and restart, expects the `user.message` to be sent before it starts.

On startup the reference loop reads the session's history, and if the last turn in that history is over, it ends at once. A loop started ahead of your message can see only a finished turn and exit. Send the `user.message` first, then start the loop.